Claude Cowork is where a user hands Claude real work, in Anthropic's description. It runs on desktop, web and mobile. Claude operates in the files and tools that the user chooses and completes multi-step tasks from start to finish. Responsibilities are divided in a simple way: the user defines the goal, and Claude figures out how to get there.